Reviewing his credential service's logs, Farid finds requests for a person named `null`. They came from the script that prepares each Claude Code cloud session on his team's machines, which pulls an identity field out of the session token before asking for access.

That script is a wrapper in a Claude Code self-hosted environment (public beta on Team and Enterprise plans), and it pipes `self-hosted-runner decode-token` output through `jq -r`. When the claim is absent, `jq -r` passes the literal string `null` downstream. Whenever the extracted claim gates an auth decision, use `jq -re`, so an absent claim exits non-zero and the wrapper can stop:

```bash
CREATOR_EMAIL=$("$CLAUDE_RUNNER_CLAUDE_BIN" self-hosted-runner decode-token \
 | jq -re '.act.email') \
 || { echo "no creator email in token" >&2; exit 1; }
```

Absence is a real case for `.act.email`, since the token carries it only when the creating surface recorded it.